Swapping the only bundle on a Claude Tag channel rule in the wrong order drops the rule's self-hosted environment. Removing the old bundle first leaves the rule empty, and the environment goes away along with that last bundle, no matter which page the removal was made from. Deleting the rule has the same effect. Add the new bundle first and the environment survives. This follows from a condition on channel rules, the name-pattern rules for Slack channels: an environment requires at least one bundle on the rule.